**Q: What kinds of products can carry EFS ZDR?**

EFS ZDR stands for Enterprise Frontier Safeguards zero data retention, and a company can offer it to eligible customers in the products it builds on the Claude Platform. When Anthropic announced the public beta on December 17, 2026, it gave four examples: a coding agent, an analytics tool, a contract review tool for legal teams, and a research tool for financial teams. Those are illustrations of products built on the Claude Platform. The customers who receive EFS ZDR through such a product have to be eligible for it.